Halfway through setting up a research task at his office desk, a property manager named Kwame has to leave for a building inspection across town. He would like to continue from his phone on the way, and he wonders whether the phone version is a different assistant.

With Claude Cowork, Anthropic's product that completes tasks across a user's files and tools, the work follows him. Cowork runs on web, desktop and mobile, and Anthropic describes it as the same Claude wherever a person works. Kwame can start the task at his desk and pick it up on his phone once he is out the door. The three surfaces are different ways of reaching one Claude.